The `financial-statements` skill in Anthropic's finance plugin does not treat its three statements the same way. Its step-by-step workflow walks through generating the income statement. The balance sheet and cash flow statement appear as reference formats. Alongside them, the skill includes GAAP presentation requirements (ASC 220/210/230) and common period-end adjustments, all as supporting reference material. The plugin lives in the `knowledge-work-plugins` repository on GitHub.